**Two chats, two different session rules**

An older chat and a newly created chat in Chat and Cowork unified can be counted as sessions under different rules, and nothing that the API returns says which rule applies to each. The cause is the gradual rollout of the Claude Enterprise Analytics API's session counting change, announced November 20, 2026. New chats can switch ahead of existing ones, and any chat not yet reached stays on the previous rule. Once a chat switches, its earlier activity keeps the counts that it already had, because there is no recount.